**Retiring-model warning in Claude Code**

The retiring-model warning appears in two situations. In the first, your Claude Code version lists a retirement date for the requested model ID on your provider. In the second, your version remaps the requested model to a newer one. Either way, an interactive session presents the warning as a startup notice. The trigger depends on what the installed version lists for the provider you use.